**Post-turn delivery of late results is not consent**

Post-turn delivery is an option for Claude API applications with async tools: once Claude has ended its turn, the application can send a `user` message that contains only late results, meaning results that arrive later in the conversation than their calls. The message has the `user` role, but the user didn't write it. If Claude's next response includes a risky call, such as a deploy or a payment, that message must not be counted as approval of the call.